# Beta names on Claude's platforms: one spelling, two delivery routes

A Claude beta feature is switched on by sending its name with the request. The name is spelled identically on every platform that accepts the beta. Platforms differ in whether they accept a given beta at all, and in where in the raw HTTP request they look for the name.

| Platform | Where the name goes |
|---|---|
| Claude API | `anthropic-beta` header |
| Claude Platform on AWS | `anthropic-beta` header |
| Microsoft Foundry | `anthropic-beta` header |
| Google Cloud | `anthropic-beta` header |
| Claude in Amazon Bedrock (`bedrock-mantle` endpoints) | `anthropic-beta` header |
| Amazon Bedrock InvokeModel API | `anthropic_beta` array in the body |

The two Amazon Bedrock rows disagree. A `bedrock-mantle` endpoint uses the header, while InvokeModel takes names from the request body and not from a header, with each name as its own array element:

```json
{ "anthropic_beta": ["thinking-binding-controls-2026-08-01"] }
```

On the header route, several betas share a single header line, with commas between the names. Repeating the header does not work on Google Cloud, which reads one `anthropic-beta` header and disregards any others.

A misdelivered name matters particularly for preserved thinking, in which earlier `thinking` blocks are replayed and checked against the conversation that came before them. The response field `input_transformations` reports blocks that were dropped, and it is present only when `thinking-binding-controls-2026-08-01` is in effect. When that name goes missing in transit, the field is absent and drops happen with no report. Logs from such a run look quiet, but they say nothing about whether the harness has been editing its history.